Gareth runs a web chat assistant for a logistics company. The model behind it has a few business tools but no way to open files, so pointing it at a path on the server accomplishes nothing. He still wants it to pull in detailed procedures only when they are needed.

The Agent Skills pattern for this is dedicated tool activation. Gareth's agent registers a tool, for example `activate_skill`, that takes a skill name and returns the skill's content. The model picks a name from the skill catalog, the list of available skills and their descriptions, and calls the tool to get the instructions. This pattern is required when the model can't read files directly, which is Gareth's case. When a model can read files, the tool is optional, though it remains useful.